**How to run /people-report in the human-resources plugin**

The people-report skill, part of the human-resources plugin in Anthropic's knowledge-work-plugins repository, builds workforce reports from your HR data.

**1. Invoke the command.** Its usage pattern is:

```
/people-report $ARGUMENTS
```

The argument is the report type: headcount, attrition, diversity, or org health.

**2. Supply the data.** Upload a CSV or describe what you have. The skill lists these fields as helpful:

- Employee name or ID, department, and team
- Title, level, and location
- Start date, plus end date if applicable
- Manager, plus compensation if relevant
- Demographics, for diversity reports, if available

**3. Skip the upload if a connector covers it.** When an HRIS (human resources information system) connector is connected, the skill instructs Claude to pull live employee data, namely headcount, tenure, department, and level, and to generate the report without a CSV.

**4. Expect the analysis to follow a set order.** The skill directs Claude to begin by understanding the question you are trying to answer. It then identifies the right data, whether uploaded, pasted, or pulled from the HRIS, and analyzes it with appropriate statistical methods. Findings are to be presented with context and caveats, and the last step is to recommend specific actions based on the data.

**5. Decide whether to share.** With a chat connector connected, the skill tells Claude to offer to share the report summary in a relevant channel.